"Haiku is on the list, so we're fine," says a teammate reviewing a trivia-night question generator that calls Amazon Bedrock's `bedrock-runtime` endpoint. The change under review shows hosts a running status line while Claude thinks through a round of questions.

The version matters here. The status lines are thinking titles, a beta Messages API feature enabled by streaming, setting `thinking.display` to `"titles"` and sending the `thinking-display-titles-2026-12-01` header. Both Claude Haiku 5.5 and Claude Haiku 4.5 are listed for it on `bedrock-runtime`. The Haiku 4.5 listing, however, comes with a warning: Claude 4.6 and earlier models might reject the beta header with a 400 error on this endpoint. Haiku 5.5 has no such warning.

If the generator uses Haiku 4.5, it needs a path for that 400 error, in which it resends without the header and with a display value other than `"titles"`.